There is exactly one opportunity to record the full secret of a new organization-management key in the Claude Console, since the value is never displayed in full after creation. The right move is to copy it immediately into your secrets manager. Later, someone looking through stored secrets can tell this one by its opening characters: a value that begins `sk-ant-admin01-` belongs to a Console Admin API key.